At a veterinary clinic chain, staff copy appointment slots out of an internal scheduling tool and paste them into prompts by hand. The tool already runs as an MCP server on the chain's cluster. The developer wants one setup to feed both a long-running booking agent and a simple question box on the website.

MCP tunnels on Claude Platform cover both cases. An upstream MCP server, meaning the server that the tunnel routes to, can be attached to a Managed Agent or to the Messages API. The booking agent's Managed Agent session and the website's Messages API request use the same address pattern:

```
https://<route>.<your-tunnel-domain>/<path>
```

With the Anthropic Helm chart, `<route>` is a key from `gateway.config.routes`, and `<path>` is whatever the server serves at. The feature is in research preview, so the developer requests access at https://claude.com/form/mcp-tunnels before building either piece.